**After reconnecting to a Claude Managed Agents session, I treat everything in the history as already handled and only act on new events. Is that safe?**

Not entirely. A tool call can pause for your decision, which shows as an evaluated permission of `ask`. A reconnecting client still has to answer paused calls, including any `ask` in the history that has no confirmation and no result. While listing past events, look for those calls and confirm each one. In the Anthropic Java SDK (beta), the answer is a tool confirmation event, where `toolUseId` is the paused call's ID:

```java
client.beta().sessions().events().send(session.id(), EventSendParams.builder()
    .addEvent(BetaManagedAgentsUserToolConfirmationEventParams.builder()
        .toolUseId(toolUseId)
        .result(BetaManagedAgentsUserToolConfirmationEventParams.Result.ALLOW)
        .build())
    .build());
```

Send `Result.DENY` instead to refuse the call.